**Q: What's the minimum Python setup to get a Claude Managed Agents session running for Outcomes?**

The Claude Cookbook Outcomes guide (May 3, 2026) uses three calls in the Managed Agents beta: create an environment, create the writer agent, then open a session that references the agent's ID and version and the environment's ID. The writer is the agent whose output the Outcomes grader checks. The system prompt and tool list are shortened here.

```python
import anthropic

client = anthropic.Anthropic()
BETAS = ["managed-agents-2026-04-01"]
MODEL = "claude-sonnet-5-5"

env = client.beta.environments.create(
    name="research-brief",
    config={"type": "anthropic_cloud", "networking": {"type": "unrestricted"}},
)
writer = client.beta.agents.create(
    name="Research Analyst",
    model=MODEL,
    system="You are a research analyst. You write one-page business briefs.",
    tools=[{"type": "agent_toolset_20260401", "configs": [{"name": "web_fetch"}]}],
    betas=BETAS,
)
session = client.beta.sessions.create(
    agent={"type": "agent", "id": writer.id, "version": writer.version},
    environment_id=env.id,
    title="Brief: EV fast-charging unit economics",
    betas=BETAS,
)
```